**What exactly is `cobrowse-sdk-api.md` in the Zoom plugin? Did someone write that endpoint list by hand?**

The list is generated. The file `cobrowse-sdk-api.md` sits in the references folder of the rest-api skill in the partner-built Zoom plugin, part of Anthropic's knowledge-work-plugins repository on GitHub. It describes itself as the authoritative endpoint inventory for Zoom's Cobrowse SDK, meaning a catalogue of the HTTP methods and paths that this API offers. Its content mirrors the official OpenAPI document that Zoom API Hub publishes for the Cobrowse SDK product area. The methods and paths in its tables are generated from the `paths` object of that Zoom API Hub document.